**Troubleshooting reference for TRES Finance exports**

The tres-report-create skill of the TRES Finance plugin for Claude Code includes an error-to-fix table that, by its author's account, covers every failure mode seen against production. Three failures are GraphQL errors in the trigger query, and two show up in the report's status.

**Query errors**

- `Variable '$X' of type 'A' used in position expecting type 'B'` means the declared type is wrong. Declare `$X` again as `B` and re-validate.
- `Unknown argument 'X' on field 'Y'` means the filter does not exist on that query. Move to a query that exposes it, often `transaction`, or drop the filter.
- `Variable '$X' is never used` means a variable was declared with no matching argument. Make it a real argument on the query or remove it.

**Status problems**

- A 200 trigger followed by `status: ERROR`, with wording like "must select exactly one …" or "required …", means the generator needs another filter. Locate the argument with the `introspect` tool, get valid values from its list query (for example `assetClass` or `internalAccount`), add exactly what is required and re-trigger.
- A report stuck at `IN_PROGRESS` indefinitely lacks a data prerequisite, such as a commit snapshot. Claude tells the user what is missing and suggests another report.

**Prevention**

The skill says that taking variable types from `introspect` instead of memory is enough to prevent the 400 type-mismatch failures. The usual types are `ReportOutputFormat` for `outputFormat`, `String` for `currency`, `DateTime` for `timestamp_*` and `[String]` for list filters. For a newly added report, `exportFormat` is the `exportType` from `availableReportTypes`, copied verbatim.